One code block that is easy to copy, entries in the form "[date saved, if available] - memory content", your own wording kept verbatim where possible, nothing summarized, grouped or left out, and a closing confirmation of whether any entries remain: that is the output you want from another AI service before moving to Claude. Anthropic's recommended export prompt requests exactly this in a single chat. It is the first step of the experimental memory import in Claude's legacy memory experience, which a small number of Team and Enterprise organizations still have.